Circleback was created to address teams producing disconnected meeting documents in isolation. According to Anthropic's case study on the company, that habit made it nearly impossible to link related work or to build on earlier conversations. Once AI models emerged, founders Kevin Jacyna and Ali Haghani recognized a chance to convert these scattered conversations into organizational knowledge that is structured and actionable.